# Decision guide: will a shorter prompt make my Claude API application faster?

**Start by naming the wait that matters.** Time to first token (TTFT) is the delay before Claude's response begins. Whole-task time runs until the work is finished. The two respond differently to prompt length.

**If users are waiting for the first token:** trimming is a real latency lever. Each input token that is not served from the prompt cache adds to TTFT, and it does so on every call that includes it. A block of unused instructions sent uncached on each turn of a chat is paid for in first-token delay on each of those turns.

**If users are waiting for the finished task:** expect less. Most of that time usually goes to writing output, so a shorter prompt mainly lowers cost.

**If the first-token wait is the target, pick among three approaches:**

| Approach | What it means | Choose it when |
|---|---|---|
| Trim | Remove the parts of the prompt the task doesn't use | Content is never needed |
| Defer | Load content only when it is needed | Content is needed some of the time |
| Make access efficient | Return only the data the task needs | A small part of something large is needed |

Images count as input to trim. Send each at the resolution the task needs.

**How many seconds will it save?** That cannot be stated in advance. The direction of the effect is predictable, but the size varies with the model, the workload, traffic load, time of day and the network, so time the change on your own application.